**Decision guide: getting a design out of Claude 3D Builds**

Claude 3D Builds (beta, on Pro, Max, and Ultra plans) creates 3D models of physical objects as artifacts. The right way to hand off a design depends on where it goes next.

**You want to print it yourself.** Use the Build it view. If the print bed is hidden, click "Parts," then "View bed." Pick your printer, click "Download 3MF," and load the file into the printer's slicer, which prepares models for printing. Review the settings there and enable supports when the design requires them.

**You want a file for other software.** Click "Share," then "Export," and choose a format:

| Format | Choose it for |
|---|---|
| STL | Most 3D programs; it carries shape only |
| 3MF | 3D printing with colors and print settings |
| STEP | Opening the design in other computer-aided design (CAD) programs |

STEP comes with three caveats. The file holds the design's shapes but leaves out its feature history. Meshes, such as scans and sculpted figures, have no STEP export. A STEP file can also retain a little data from a part you deleted, so pick STL or 3MF when that deleted part is confidential.

**You want someone to look at it in Claude.** Click "Share," as you would for any artifact. People who have view-only access or a public link can't export your design directly. That isn't a full block on copies: if they have 3D Builds, they may be able to duplicate the design and then change or export their own copy.